**Q: What's the actual Python for wrapping a session event send in my own span? I'm using the beta sessions calls in the Anthropic SDK.**

Get an OpenTelemetry tracer with `trace.get_tracer("my-service")`, open a span with `start_as_current_span`, and put the SDK call inside the `with` block. Here `client` is your `Anthropic` client and `session` is an existing session.

```python
from opentelemetry import trace

tracer = trace.get_tracer("my-service")

with tracer.start_as_current_span("summarize_issues"):
    client.beta.sessions.events.send(
        session.id,
        events=[{"type": "user.message", "content": [{"type": "text", "text": "Summarize the open issues"}]}],
    )
```

The `summarize_issues` span then contains the Anthropic Python SDK's span, which in turn contains the Claude API span. Both `"my-service"` and `"summarize_issues"` are names that you pick.